A live subtitle panel for a cooking-class assistant shows Claude's words as they stream in. The developer's only failure check reads the stop reason at the end, and a tester reports one session that ended with an API error instead.

The assistant runs on the Claude SDK tool runner (beta), the helper that handles the tool loop. Wherever message threads are available, the runner uses a thread by default, with no opt-in from your code. In the rare case that output doesn't match its schema, some streams on a thread finish with an API error.

The developer should therefore cover two outcomes: that API error, and the `schema_enforcement_failed` stop reason that models later than Claude 5.5 can put on the final message. The thread is a default and not a requirement, so running the tool runner without one is also possible.